**`usage` in a List Sessions (Amazon Bedrock) item**

`usage` reports a session's cumulative token usage in the response of List Sessions, the beta Claude Managed Agents endpoint on Amazon Bedrock. In a list it contains only two numbers, `input_tokens` and `output_tokens`:

```json
{
  "usage": {
    "input_tokens": 0,
    "output_tokens": 0
  }
}
```

`input_tokens` totals the input tokens consumed across all turns, and `output_tokens` totals the output tokens generated across all turns. Both numbers are optional int64 values, and the whole `usage` object may be null.